**Q: I've built my customer page and my agent page with the Zoom Cobrowse SDK, and I'm working alone. How can I check that the two sides actually connect?**

Play both roles yourself. The get-started guide in the Zoom plugin (anthropics/knowledge-work-plugins) says to open two browsers, or one incognito window plus one normal window, with the customer page in one and the agent page in the other. On the customer page, click "Start Support Session" and note the 6-digit PIN that appears. Then enter that PIN in the iframe on the agent page. When the connection works, the agent sees the customer's browser and both sides show a "Connected" status. To finish the test, either side can click "End Session" to terminate it.